Freelance consultant Mei Ling has just added database tools to Claude Code for a client project, and she is unsure how they are supposed to log in to the client's SAP HANA system. One of her project folders holds a file with connection details, and another has nothing of the kind.

Configuring connection credentials is the step that follows installing the SAP HANA CLI plugin, and there are two routes. The plugin checks `default-env.json`, `.env` and other standard sources for SAP HANA credentials, so those are the places for details she already has in a file. Alternatively, she can set up the connection interactively by running this command:

```
npx hana-cli connect
```

The command carries the name of hana-cli, the open-source project that the plugin wraps. With credentials in place, Mei Ling can ask Claude about the database in natural language.